**Pausing an agent to clear the way for an archive or delete**

Pausing a session's agent is the fix when a restored self-hosted Claude Managed Agents server rejects an archive or delete. After a database restore, you archive each session that ended after the backup and delete again each one you had deleted. A session that is `running` refuses both operations, and one that is `idle` with a queued message can refuse the archive. Retry once the agent reaches `paused`. Interrupting the session is a poor substitute, since the agent can then answer a queued message again.